**Worked example: an undocumented legacy system at PwC**

Suppose a client contacts PwC's legacy and mainframe modernization practice at the last minute and says, "We run AS400." Partner Ussama Baggili told Anthropic that such requests are common. Other clients bring an ERP (enterprise resource planning) system for supply chain or a healthcare TPA (third-party administrator) system. These systems lack documentation, or contain code that nobody can read anymore because the people who wrote it have retired.

**The earlier approach.** Discovery, the work of finding out what the system does, took significant effort: collecting and manually reviewing documentation, interviewing stakeholders, reviewing findings, iterating on interim deliverables and shaping a recommendation. Baggili put such an engagement at six weeks.

**The precondition.** The client has to give PwC access to its code.

**The approach with Claude Code.** Given that access, PwC runs the analysis in Claude Code and quickly returns a point of view in a package that Baggili called "deliverable-worthy." He said the agent can perform the majority of the discovery activities, which brings the engagement to about two and a half days. The client ends up with documentation for the system.

**The form of the output.** Baggili also used Claude Code to produce decks and HTML deliverables. According to him, clients gravitated toward these because they could click through them quickly, and the deliverables were no longer shelfware, meaning material that sits unused. What began for him as 100% coding work shifted toward non-coding output, which he found more valuable for clients.